**I keep hearing about a "Productivity" plugin for Claude Cowork. What's actually in it?**

The Productivity plugin is a bundle of skills for Claude Cowork covering inbox sweeps, daily rundowns, meeting prep and decision logs. It ships with `/start` and other personal-planning skills, including `/task-management`. These skills come already structured to walk through a calendar and gather context for each event, so you don't have to design that routine from scratch. Treat them as a starting point: they give you a working shape for planning your week, which you can then adjust to your own practices. If your admin manages plugins, it may not be available to you yet.